Skill content scanning covers custom Agent Skills uploaded in two places, claude.ai and Claude Cowork. Custom Skills are the packages of instructions and resources that an organization creates for Claude itself. The feature is for Claude Enterprise organizations, which can choose to turn it on. Two upload routes fall outside it: Skills uploaded through the Skills API (the `/v1/skills` endpoints) and Skills uploaded through the Claude Console are not scanned.